**Moving past the limits of step-by-step chat**

Chatting with an AI means steering each step yourself, which limits the time savings to the moments when you are present. The alternative is delegating an entire workflow and learning to tell whether its outcome is trustworthy. A scientist who practices this ends up with a weekly reporting agent for their field and a tested skill that handles some of their work in their own manner. Claude Academy's beta course AI Fluency for Scientists covers it under "Learn to work agentically."